**Q: I've budgeted my work around Claude Ultra's weekly limits. As long as I stay under them, can I count on never being restricted or interrupted?**

You can't count on that. The weekly limits on Claude Ultra, one across all models and a separate one for Fable, aren't the only limits that may apply. To manage capacity and ensure fair access for all users, Anthropic may limit your usage in other ways at its discretion. Examples include weekly and monthly caps, and limits on model and feature usage. Anthropic also doesn't guarantee uninterrupted service on the Ultra plan. Staying under your weekly allowance therefore doesn't rule out another limit or an interruption during your work.